**I typed `/remote-control` and got "Remote Control requires a claude.ai subscription." But I do pay for a plan! What gives?**

Claude Code shows that error when you aren't signed in with a claude.ai account, or when some other credential takes precedence over your login. Signed out, `/remote-control` may also word it as `/remote-control requires a claude.ai subscription.`, while `claude remote-control` says `You must be logged in to use Remote Control. Remote Control is only available with claude.ai subscriptions.` Sign in from your shell:

```bash
claude auth login
```

If the message names another credential, such as an API key, remove it and restart Claude Code. Remote Control is available on Pro, Max, Ultra, Team, and Enterprise plans.